Once a Zoom integration has been routed to a Rivet-based server workflow, the implementation work can involve handling auth, consuming webhooks, wrapping APIs, composing several modules or following Lambda receiver patterns. Reference material for those five tasks is collected in a skill named `rivet-sdk`, which covers the Zoom Rivet SDK. That skill ships with the partner-built Zoom plugin for Claude, found under `partner-built/zoom-plugin` in the anthropics/knowledge-work-plugins repository that Anthropic hosts on GitHub.